# Decision guide: which file to import into the Enterprise Admin Console

The Enterprise Admin Console can start from an existing Claude Desktop configuration. It reads four formats: JSON, `.reg` files, `.mobileconfig` profiles, and XML `.plist` files. The right file depends on where the configuration lives today.

| Where the configuration lives | File to use |
|---|---|
| macOS with MDM | The deployed `.mobileconfig` profile or XML `.plist` file |
| Windows | The `.reg` file you deploy, or a registry export |
| Linux | `/etc/claude-desktop/managed-settings.json` |
| Bootstrap server | The JSON that the server returns |
| The workstation where you built it in the app | **Export > JSON config** in the in-app configuration window |
| A device configured by an MDM profile or registry policy | **Export > JSON config (redacted)** in the same window |

**Signed or binary macOS files.** For a signed profile or a binary `.plist`, the console displays the command that converts it.

**Hand-written JSON.** Keys go at the top level, spelled exactly as in the configuration reference.

**Group Policy or Intune.** On a device that has the policy, run this in Command Prompt from a folder that doesn't sync to a cloud drive:

```bat
reg export HKLM\SOFTWARE\Policies\Claude claude-policy.reg /y
```

Swap `HKLM` for `HKCU` when the command writes nothing or the console reads no settings. The resulting `claude-policy.reg` exposes all values, credentials included, as plain text. Delete it after uploading.

**The redacted export.** This option needs Claude Desktop 4.23118.0 or later. It masks the values of API key, token, and header settings, but other secrets can remain in URLs, arguments, and text fields, so check those before you upload or share the file.